# FAQ: where should a Claude Tag Bundle be attached?

A Bundle holds domain entries (allow and block rules for hosts) and credentials. The Claude Tag API that manages them is in beta and limited to Claude Enterprise organizations. These answers apply to environments that Anthropic hosts, where Agent Proxy checks each request that passes through it.

**Does the attachment point change the outcome?**
Yes. Agent Proxy looks at Bundles on the Slack channel first, then on the channel's workspace, then on your Slack defaults, and finally at wider attachments such as your organization. The first level with a matching domain entry or Bundle credential decides.

**We apply one Bundle to forty channels through a rule in claude.ai. Is that a wide attachment?**
No. A Bundle that arrives through such a rule sits at level one in each of those channels, exactly as if someone had attached it directly.

**How do we cover all of our workspaces?**
Attach the Bundle to your Slack defaults. They span every workspace and come third, behind channel and workspace Bundles and ahead of organization-wide ones.

**Can every channel use a credential from a workspace Bundle?**
Not a channel with channel-only access. Credentials from its workspace, or from any wider level, are unavailable there.

**Should a channel also get an allow entry for requests that a credential already matches?**
Leave it out. A request that an allow entry lets through usually still receives the matching credential, even one from a wider level. In some channels, including those with channel-only access, a request that matches both can be sent with no credential.